**Before I post anything in anthropics/claude-ai-mcp, which topics count as in scope there?**

Five areas are in scope for this GitHub repository, the hub for MCP (Model Context Protocol) integration in Claude.ai. Integrations means connecting MCP servers to Claude.ai. Session management takes in initialization, reconnection and lifecycle behavior. Protocol support covers SSE, Streamable HTTP and transport changes. Tool and resource handling is about how Claude.ai discovers MCP tools and invokes them. The last area, OAuth and authentication, concerns token handling for MCP servers. A reconnection problem, for example, falls under session management, and a token problem falls under OAuth and authentication.